A developer who wants a tool's output cached, or otherwise altered, before Claude receives it can do so inside the beta tool runner of the Claude SDKs, though the route depends on the language. In Ruby, the results already sit in the runner's messages array and get edited there. In PHP, the application constructs the result by hand and pushes it. With Java or Go, the `cache_control` setting for prompt caching belongs on the content block nested inside the result, returned by the tool's own function.